A sponsor's safety associate keeps receiving reports of grave events that lack key details and wants a checklist to send to sites. Anthropic's clinical trial protocol skill lists what a serious adverse event (SAE) report form contains. It begins with participant information: study ID, initials, age and sex. It gives the event term, start and stop dates, and outcome. It states which seriousness criterion was met, such as death, life-threatening or hospitalization, and the severity as a CTCAE (Common Terminology Criteria for Adverse Events) grade. It records the relationship to the intervention, whether the event was expected or unexpected, and the action taken with the intervention: held, reduced, discontinued or none. Concomitant medications and procedures are listed. Last comes the investigator narrative, describing the event, its clinical course and its outcome.